**Why repeating a create won't refresh a memory**

A script that rewrites `/preferences/formatting.md` each night cannot simply run create again on the same path. In Claude Managed Agents memory stores (beta storage that outlasts a session), create never replaces a memory that is already stored. The script should keep the memory's ID and send the new text to the update endpoint, `POST /v1/memory_stores/{memory_store_id}/memories/{memory_id}`. In Python, where `mem` is the existing memory and `store` is its store:

```python
client.beta.memory_stores.memories.update(
    memory_id=mem.id,
    memory_store_id=store.id,
    content="Always use 2-space indentation.",
)
```